Before a lab meeting, a doctoral student has to explain how recent methods detect unintended CRISPR edits and where each one fails. So far he has a folder of PDFs and a half-filled table.

Literature and evidence synthesis is a use case for ToolUniverse, the desktop extension that adds scientific tools to Claude in the Claude Desktop App. Claude can search several databases (PubMed, Europe PMC and bioRxiv), summarize papers and pull out key findings. It can also analyze citation networks with Semantic Scholar, identify trends through temporal analysis and cross-reference clinical trial data from ClinicalTrials.gov. This prompt asks for the table he needs:

```
Search PubMed and Europe PMC for recent CRISPR off-target detection methods, extract key experimental settings and reported failure modes, and produce a structured comparison table with citations.
```